A SaaS agreement that says nothing about AI training does not pass review by default. Claude reports the silence and recommends asking for an explicit prohibition or a defined carve-out tied to each of seven dimensions: explicit grant, implicit grant via policy, anonymization standard, competitive contamination, opt-out scope and durability, output ownership, and downstream regulatory chain. Each dimension is matched to a position under `## AI/ML training rights` in the team's practice profile. The rule comes from saas-msa-review, a skill in the commercial-legal plugin of Anthropic's claude-for-legal repository.